Noor manages the office of a veterinary practice. A colleague told her that Claude's business subscription can now be bought for only a couple of people, and before she brings it to the practice owner she wants to check whether conditions are attached.

Anthropic's announcement of July 16, 2026 says that new Claude Team plans have a two-seat minimum, down from five, and it states where that minimum holds. First, it applies when the Team plan is bought on claude.ai. Second, it applies in the locations where the Team plan is available. The announcement also speaks of new Team plans, which describes the purchase that Noor has in mind. So she has two things to confirm: that the practice is somewhere the Team plan is offered, and that she makes the purchase on claude.ai. If both hold, she can order as few as two seats.